Whenever Slack has a transcript for a recorded clip, Claude in Slack can read that transcript, which Slack itself supplies. That is how Claude Tag works with this kind of message following the Claude Code 2.1.300 changelog, where the addition is described as support for Slack voice clips.